**Turn five carries the reasoning of turns one to four**

By the fifth turn of a conversation on Claude Opus 5.6, the reasoning from the first four turns is still in the model's context and is included in the input token count. A developer arriving from Claude Opus 4.1 won't have seen this, since that model strips prior reasoning out. What accounts for the difference is the handling of earlier thinking blocks, which Claude Opus 5.6 retains.